**I left `thinking` and effort off my fallback entry. What values does that attempt end up with?**

Under the `server-side-fallback-2026-07-01` beta of server-side fallback on the Claude API, four settings share one lookup order: `thinking`, `speed`, `output_config.effort`, and `output_config.task_budget`. The entry's own value wins. Without one, the request's value is used, provided the fallback model supports it. Otherwise the fallback model's default applies, and no error is raised.

So your attempt inherits from the request where it can. To bypass the request's value and get the model's default, send `null`:

```json
{"model": "<fallback-model-id>", "output_config": {"effort": null}}
```

`max_tokens` is the exception: `null` there is treated as if you hadn't set it.